**Q: My Zoom Mail plugin throws a redeclaration error as soon as I write `let zoomSdk`. What's going on?**

The name is already taken. The Zoom Apps SDK defines `window.zoomSdk` globally, so declaring a variable called `zoomSdk` with `let` produces a redeclaration error. The Zoom Mail reference in the partner-built Zoom plugin for Claude flags this with an "IMPORTANT" comment and avoids it by assigning the global object to a variable with a different name:

```javascript
// IMPORTANT: Do NOT declare "let zoomSdk" - causes redeclaration error
// The SDK defines window.zoomSdk globally
let sdk = window.zoomSdk;
```

From there, the reference's examples call the SDK through `sdk`, as in `sdk.config(...)` for initialization.